**A run headed somewhere else entirely**

Mei, a product researcher, wanted a synthesis of what interviewees said about onboarding. A few steps in, the plan shows Claude assembling a competitor pricing comparison. Reading her prompt again, she sees it was ambiguous about the goal, and a one-line correction won't cover the gap.

Claude Cowork lets the user stop a run that is substantially off track, refine the prompt, and start again with what they learned. A smaller drift, such as the wrong tone or format, calls only for an interruption and a redirect mid-task.

Mei stops the run. The false start showed her what was missing, so her new prompt names the deliverable as a one-page brief on onboarding pain points and names the interview transcripts folder as the input. Then she starts the task again.